`delete:compliance_user_data` is the Compliance API scope that allows a Compliance Access Key to delete chats, files, projects and code artifacts, and the deletion is permanent. Storage rules follow from that power. A Compliance Access Key must never be placed in source control or in SIEM forwarder configuration, and a secrets manager is the place for it. Console Admin API keys get the same treatment.